Marta manages customer support for a small bike-parts shop. Her chatbot already handles many questions, yet she still spends mornings clicking between the ticket queue, chat logs, call records and the list of new prospects. She wants one assistant that can work across all of it.

Because her chatbot runs on Chatbase, the answer is the Chatbase plugin in the Claude marketplace. It is the official Chatbase customer support MCP server and Claude connector, meaning it gives Claude a set of tools that act inside a Chatbase workspace. Once it is connected, Claude can work help desk tickets, fix wrong answers given by the chatbot, update its knowledge, and review conversations, leads and calls. Marta adds it with the listing's "Add to Claude" button and signs in with her Chatbase account, which is required.